Two researchers want Claude to run heavy scientific models such as structure prediction. Ines has a lab workstation with an NVIDIA graphics card, while Paul has only a thin laptop.

Claude Science offers a route for each of them. Ines can connect her own compute. When the connected compute has an NVIDIA GPU, Claude can run AlphaFold2, Boltz-2, DiffDock-L, ESM-2, Borzoi, scGPT, and other models on it.

Paul can use a cloud GPU service's connector, where a connector is what lets Claude use an outside service. Through it, Claude can run the six named models: AlphaFold2, Boltz-2, DiffDock-L, ESM-2, Borzoi, and scGPT. The cloud GPU service bills Paul for that use, so he should plan for charges from that service.